**Setting up Claude Code for my team. Does the shared instructions file have to be in the repo root, and what should it say?**

You have two choices of location: `./CLAUDE.md` or `./.claude/CLAUDE.md`. Either one serves as the project instructions, the markdown file that Claude Code reads at the start of each session, and it reaches team members through version control. Fill it with guidance that applies to anyone working on the project: build and test commands, coding standards, architectural decisions, naming conventions and common workflows. Since the whole team receives it, stick to project-level standards and leave personal preferences out. Those fit in `~/.claude/CLAUDE.md` for all of a person's projects, or in `./CLAUDE.local.md` for this project alone.